In a bookkeeping app, Claude starts a slow ledger reconciliation. The accountant types "Use March, not April," and the chat sits silent for minutes because the program is blocked until the job finishes.

The app uses async tools on the Claude Messages API, which run slow calls in the background. A loop modeled on Anthropic's async tool loop tutorial pauses in two places. One is a hold, where Claude has called only the `wait` tool and the loop leaves that call unanswered, for up to 600 seconds in the tutorial. The other comes after Claude ends its turn while a call runs, when the tutorial waits up to 30 minutes.

An application that accepts user input should stop waiting as soon as the user sends a message, in both places. The guidance titled "Answer a wait call" and "Continue after Claude ends its turn" describes what to send.